**Q: I've heard that the company behind Devin builds on Claude, and that the idea is for developers to oversee agents instead of typing the code themselves. Have I got that right?**

Yes, that matches how it is put on the page for the Anthropic and Cognition webinar "Mastering Async Agents: Production Insights from Cognition Labs". According to that page, Cognition, the maker of the AI Software Engineer Devin, uses Claude to deploy agents that work independently on complex tasks. The webinar calls these async agents. The page says this enables new workflows in which developers become supervisors rather than hands-on coders, so the agent carries out the task on its own while the developer's role moves toward overseeing it.